Volunteers at a local library use a Claude API tool that writes catalog blurbs from book records. For a hillclimb, a loop in which an analyzer studies results and proposes prompt fixes, the developer fed it only the worst-scoring eval cases. The proposals all concern garbled titles and half-empty records, and none address ordinary books.

This outcome is guaranteed by the train slice. An analyzer given only the worst-scoring cases sees nothing but pathological examples, so its fixes target the tail and not the population as a whole. The same hand-picking also brings regression to the mean, with those cases improving on re-run by chance. The developer should redraw the train/test split at random, stratified by `tags[0]` (each case's first tag). Within that representative train slice, the analyzer remains free to focus on failures.